Kofi, a platform engineer at an online grocer, set a repository to review only on request. Later he found reviews on pull requests where nobody had asked for one. In another repository, the automatic reviews he expected had stopped appearing.

One thing to check is whether those repositories contain a Claude Approvals policy file. In Claude Code Review, the **Review runs** setting normally decides how many reviews a pull request gets, with the choices **Once after PR creation**, **After every push**, and **Manual (@claude review)**. A repository with a Claude Approvals policy file is an exception in both directions: reviews can start that **Review runs** wouldn't start, and automatic ones can stop. Because spend depends partly on the number of reviews, Kofi can't forecast such a repository's cost from **Review runs** alone.